**Questions and answers: packages and Zod in a v1 MCP server**

These answers describe the Node/TypeScript guide in the mcp-builder skill of Anthropic's anthropics/skills repository. It covers v1 of the Model Context Protocol (MCP) TypeScript SDK and is only for projects that already depend on v1.

**Which packages does the package.json template list?**
The runtime dependencies are `@modelcontextprotocol/sdk` at ^1.6.1, `axios` at ^1.7.9 and `zod` at ^3.23.8. The devDependencies are `@types/node` at ^22.10.0, `tsx` at ^4.19.2 and `typescript` at ^5.7.2.

**What does Zod do there?**
Zod provides runtime type validation, and the guide applies it both to tool input and to API responses.

**How is tool input checked?**
The complete example, written for a fictional Example Service, defines a search schema closed with `.strict()` so that extra fields are forbidden. `query` must be 2 to 200 characters long. `limit` is an integer between 1 and 100 that defaults to 20. `offset` is an integer no lower than 0 that defaults to 0. The output format uses an enum and defaults to markdown:

```typescript
enum ResponseFormat {
  MARKDOWN = "markdown",
  JSON = "json"
}

response_format: z.nativeEnum(ResponseFormat)
  .default(ResponseFormat.MARKDOWN)
```

**How are API responses checked?**
A schema such as `UserSchema` is built with `z.object`, the type comes from `type User = z.infer<typeof UserSchema>`, and the fetching function returns `UserSchema.parse(data)`.

**What does the guide warn against?**
It marks the following as bad, because it has no type safety:

```typescript
async function getUser(id: string): Promise<any> {
  return await apiCall(`/users/${id}`);  // No type safety
}
```